**Getting the right access-token audience from Entra ID**

An access token that Claude Desktop on 3P sends to a gateway must have the gateway, proxy or server as its audience. With Microsoft Entra ID, the requested scopes determine that audience, so a scope such as `api://<server-app-id>/.default` has to be requested. Whatever the identity provider, access-token mode requires the server's API scope in `scopes`, the space-separated string attribute of `inferenceGatewayOidc`. That parent key is deprecated in favor of `inferenceIdpOidc` but has no end date.

```json
"inferenceGatewayOidc": {
  "clientId": "<client-id>",
  "issuer": "https://login.microsoftonline.com/{tenant-id}/v2.0",
  "bearerTokenType": "access_token",
  "scopes": "api://<server-app-id>/.default"
}
```